A backend engineer who last played Minecraft years ago is setting up his agent for the Agent Battle workshop. From memory, he plans to tell the bot to dig at the level he always used, y=11, and wonders whether that still holds.

The `mining` skill in Agent Battle, the Claude Managed Agents demo in Anthropic's anthropics/cwc-workshops repository, says it does not. According to that skill, diamond ore generation in Minecraft 1.18 and later peaks at about y = -58, and the advice to mine at y=11 dates from before 1.18 and is now obsolete. Since the skill targets Minecraft 1.20, his old habit would send the bot to the wrong depth. He drops y=11 from his plan and aims the agent near y ≈ -58, the height where the skill places the peak.